"Max API fit" is a screenshot sizing approach that Anthropic recommends for Claude computer use with the Claude 4.6 family and Claude Opus 4.7. For each image, it computes the largest resolution that fits the API limits while preserving the source's native aspect ratio, which uses the full pixel budget. Anthropic's May 13, 2026 guide calls the method slightly more complex and describes its accuracy improvement over a fixed 1280x720 as modest. Its benefit is avoiding distortion, such as that caused by forcing a 16:9 source into a 4:3 display resolution.